**Q: When the merchant agent calls a tool in `merchant_agent_sdk`, where does that call actually go? A separate server I need to host?**

No separate server is involved. In `merchant_agent_sdk`, the Agent SDK runtime in Anthropic's commerce-agents repository, the Claude Agent SDK starts the Claude Code CLI, and that CLI makes `mcp__merchant__*` tool calls into your own process. There they reach `merchant_tools.py`, an in-process MCP server built over `MerchantToolExecutor`. Alongside it, `agent.py` provides two functions: `make_options()` builds the options, and `run_turn()` sends a message and collects the turn. Store data comes from a `MerchantBackend`, which is the mock `MockRetailMerchant` by default and your own backend in production.